Expecting a single line of text, a crossword-app developer sent a greeting to `claude-opus-5-6` from his terminal and got a block of JSON instead. Nothing went wrong. The `ant` CLI's `ant messages create` command prints the full Messages API response object:

```json
{
  "model": "claude-opus-5-6",
  "id": "msg_01YMmR5XodC5nTqMxLZMKaq6",
  "type": "message",
  "role": "assistant",
  "content": [
    {
      "type": "text",
      "text": "Hello! How are you doing today? Is there something I can help you with?"
    }
  ],
  "stop_reason": "end_turn",
  "usage": { "input_tokens": 27, "output_tokens": 20 /*, ... */ }
}
```

The reply he wanted sits in `content`, an array of blocks, here one block of type `text`. Around it are `model`, `id`, `type` with the value `"message"`, and `role` with the value `"assistant"`. The `stop_reason` in this example is `"end_turn"`, and `usage` reports `input_tokens` and `output_tokens`. When he later generates clues and needs only one field, the CLI's built-in `--transform` query can extract it.